Adding up the durations of all Claude API responses in an irrigation-advice app accounts for only part of what farmers wait. The developer suspects her timing code is broken.

More likely, the missing seconds are spent outside the model. A Claude API task's wall-clock time includes everything that happens there: tool execution, the network, queues, a compaction, a rate-limit retry and the application's own processing. In her app, that could be the soil-sensor tool running, a request sitting in a job queue, or her own code formatting the schedule.

Less time outside the model is one of five ways to shorten a task. The others are fewer calls, a shorter time to first token, fewer output tokens and faster output. She should time each outside step separately, change the largest, and confirm by measurement that the total wait fell.